**Direct URLs in Zoom recording resources**

A recording resource returned by the Zoom MCP server may include a direct URL. The zoom-mcp skill, part of the partner-built Zoom plugin in Anthropic's knowledge-work-plugins repository, instructs that such a URL be fetched with the same bearer token, the access token already used for the Zoom MCP call. The skill's stated reason is that the URL is not public by default.